**Why reworded or longer answers passed the Cookbook RAG evaluation**

One generated answer set out two embedding formats as bullet points, and another explained prompt chaining with added benefits such as traceability and debugging. Neither matched its reference word for word, yet both were marked correct, since no critical information was missing and nothing conflicted with the Correct Answer, the reference for each question. This is substance-based grading, as practised by Claude 3.5 Sonnet while acting as judge in the end-to-end evaluation of the Claude Cookbook's RAG (Retrieval Augmented Generation) guide, published July 2, 2024.